Whether to state a goal or spell out steps depends on what the user cares about. If the process itself matters, as with a metric that must be computed identically every time, the steps should be written out. If only the result matters, a goal works better, because listed steps can limit Claude to the user's own ideas while a goal lets it look for a better route. Anthropic offers this guidance for Claude Fable 5 in Claude Cowork, where it says whole jobs can be handed over with far fewer prompts in between.